**One of our users has `"amount": null` in the effective spend limits response. So she's completely uncapped, right?**

Not necessarily. In the Claude API's List Effective Spend Limits endpoint (`GET /v1/organizations/spend_limits/effective`, beta, Claude Enterprise organizations only), a `null` `amount` says only that no limit applies for the `period` on that particular row. Periods resolve independently of one another, so she could have no daily limit and still be capped monthly. Look at her other rows before drawing a conclusion.

When `amount` does have a value, it's a decimal string holding a non-negative integer in the minor unit of the row's `currency`. For USD that means cents, so `"50000"` is a limit of $500.00.